A poetry-workshop app on Claude Haiku 5.5 tidies stored messages on the way out: it trims their ends, drops blank pieces, wraps plain strings into blocks, and collapses double spaces and blank lines inside the text. Reasoning from earlier turns keeps getting lost, and the developer wonders which cleanup is responsible.

Claude Haiku 5.5 has preserved thinking, so the Claude API checks that messages before a replayed `thinking` block are unchanged. For text, the check tolerates three differences:

- string content versus a single text block
- leading or trailing whitespace of a text block
- whitespace-only text blocks

A change to interior whitespace counts as an edit. The collapsing step is therefore the culprit, and it must stop touching messages that were already sent. `prefix_diff.py`, run over captured requests, applies the same rules and names the first changed character, which confirms the diagnosis.